Some files in a Claude Managed Agents (beta) session sit at a location that the developer chose, and others sit at one built from an ID. Both kinds live under `/mnt/session/uploads/`. A chosen location such as `/mnt/session/uploads/src/main.py` means the resource specified `/src/main.py`, while the pattern `/mnt/session/uploads/<file_id>` means it specified nothing. The optional field behind the difference is `mount_path`. A developer who skips it should give the uploaded file a descriptive name so the agent can identify it.